# Worked Example: One Filing Through docket-watcher

Suppose a stipulation appears on the docket of an active federal matter monitored by `docket-watcher`, the Managed Agent template in Anthropic's anthropics/claude-for-legal repository.

**Retrieval.** The agent pulls filings that are new since its last check. A federal matter is covered by CourtListener / PACER, whereas a state trial court matter would be covered by Trellis. Only the `docket-reader` tier touches the filing. It has just the `Read` and `Grep` tools plus read-only trellis and courtlistener connectors, and it passes along length-capped, schema-validated JSON.

**Mapping.** The filing type is mapped to candidate deadlines, which are cross-referenced against the matter's history and open deliverables. An error can enter here. The README calls filing classifications heuristic and names a stipulation read as a discovery dispute as one way to get a wrong deadline rule, along with an administrative motion read as a dispositive motion. The reviewer should read the stipulation itself and not rely on its label.

**Writing.** The `tracker-writer` tier holds write access, with `Read`, `Write` and `Edit` and no connectors. Without ever seeing the raw filing, it produces the docket status report, `./out/docket-report-<date>.md`, and the structured deadline feed, `./out/deadlines.yaml`.

**Delivery.** Routing is up to the deploying team. The docketing system ingests `./out/deadlines.yaml`, the narrative report goes to Slack, email or a matter management workspace, and any critical flag goes to the person the team has chosen to alert.